To preview content while an event is still being generated in the Claude Managed Agents beta, opt in on the stream connection. Both session-level and per-thread streams support this. The parameter is `event_deltas`, written `EventDeltas` in C# and Go, `eventDeltas` in Java and PHP, `--event-delta` in the CLI and `event_deltas[]` with curl. The previews that then arrive are called event deltas. They are stream-only, so a session's persisted event history never contains them, and a connection without the parameter does not get them.